In the employment-legal plugin of Anthropic's claude-for-legal repository, the `hiring-review` skill gives Claude four things to check when reviewing a hire: jurisdiction, classification, restrictive covenants and background check compliance. After those checks, it directs Claude to flag anything that hits the jurisdiction-specific escalation table, the jurisdiction-aware table that the plugin builds during its cold-start interview.